**How does modernize-brief decide whether a phase runs uplift, transform or reimagine?**

The goal you stated decides it. `/code-modernization:modernize`, the code-modernization plugin's starting command, writes your goal, target and what must stay true into `INTENT.md`. The modernize-brief command takes that as the plan's objective and never overrides it with a guess. The goal then maps to each phase's build command:

- A newer version of the same technology means `uplift`, a same-stack version bump.
- A rewrite in another technology means `transform`, a cross-stack module rewrite.
- A rebuild on a new architecture means `reimagine`, a greenfield rebuild.

If there is no `INTENT.md`, the pattern identified in the assessment decides instead.